**"Connection refused" in Claude for M365**

In the Claude for M365 Office add-ins (Claude for Excel, PowerPoint, Word, and Outlook) connected through a third-party platform such as an LLM gateway, Amazon Bedrock, Google Cloud Vertex AI, or Microsoft Foundry, a "Connection refused" or network error means the gateway URL or cloud endpoint can't be reached from the user's network. Four things need checking: that the URL is correct, that the service is running, that no firewall or VPN restriction blocks the connection, and that every domain on the network allowlist is allowed.